**Q: My system prompt clearly says to respond immediately and skip deliberation, yet Claude Fable 5.2 still thinks first. Is my wording too weak? Should I put it in caps?**

The wording probably isn't the problem. In Anthropic's testing, an instruction to answer directly without deliberating didn't stop Claude Fable 5.2 from thinking at `medium` effort and above, so a prompt is not a dependable off switch at those levels.

How much the model thinks is set by the effort level. At `high`, the default on the Claude API, and at the levels above it, Claude Fable 5.2 thinks before almost every reply. If basic requests are slow or costly, lower the effort for those turns, then check against your own evals that quality holds.